**I'm new at my company and use Claude a lot. If I run into my monthly limit halfway through a project, am I just stuck?**

Not necessarily. Claude Enterprise has a feature called spend limit increase requests. As you get close to your spend limit, which is the monthly amount your organization allows you, you are notified. Once you have reached the limit, you can request more.

That request goes to your organization's admin, meaning someone with the Owner or Primary Owner role, since those roles can change spend controls. Reaching the limit pauses your usage, and the request is the way to ask for room to keep going. The option to request more becomes available when you reach the limit, while the earlier notification tells you that you are near it.